Three options stop Claude Code from running dynamic workflows for you personally. For a change that lasts between sessions, flip Dynamic workflows off in `/config`, or put `"disableWorkflows": true` in `~/.claude/settings.json`. For a switch tied to a particular environment, use a variable that is read when Claude Code starts and takes effect wherever it is defined:

```
CLAUDE_CODE_DISABLE_WORKFLOWS=1
```